Because an 8D report is delivered to a customer against a contractual format, it should be written on a template that belongs to the plant or to the customer. In the Claude for Manufacturing plugin, that template is captured during the `onboarding` skill, which also learns a plant's systems, exports, shift pattern and vocabulary. The instruction to draft the eight disciplines on that captured template is given to Claude by the plugin's root-cause-capa skill.